Olu is setting up the Java web-search chatbot for a research group and wonders where the application learns which search program to start and which key to hand it.

In the Spring AI client example for the Model Context Protocol (MCP), servers that use the stdio transport are listed in `mcp-servers-config.json` under `mcpServers`:

```json
{
  "mcpServers": {
    "brave-search": {
      "command": "npx",
      "args": ["-y", "@modelcontextprotocol/server-brave-search@0.6.2"],
      "env": {
        "BRAVE_API_KEY": "<PUT YOUR BRAVE API KEY>"
      }
    }
  }
}
```

The entry named `brave-search` runs `npx` with version 0.6.2 of the Brave Search server package and passes the key through `env`. Olu replaces the placeholder with his Brave key and keeps that key secure. The application finds the file through `spring.ai.mcp.client.stdio.servers-configuration`, set to `classpath:/mcp-servers-config.json`. He also needs npm installed, because it includes `npx`.